One of four speakers has dropped out of a conference producer's Zoom session, and she needs her script to take that person off without clearing the others. The Zoom Meetings API calls these people panelists, and it has two DELETE calls with nearly identical names. The Zoom plugin's reference in Anthropic's knowledge-work-plugins repository lists them with their operation IDs:

```
GET    /webinars/{webinarId}/panelists                webinarPanelists
POST   /webinars/{webinarId}/panelists                webinarPanelistCreate
DELETE /webinars/{webinarId}/panelists                webinarPanelistsDelete
DELETE /webinars/{webinarId}/panelists/{panelistId}   webinarPanelistDelete
```

A DELETE on the bare `/panelists` path removes all panelists. To remove only one, the producer must include the `panelistId`, which makes the call `webinarPanelistDelete`, in the singular. She can then add a replacement with the POST and confirm the lineup by listing panelists with the GET.